Waiting, repairing and investigating are the three main reactions to a single failed Claude Plugins API upload request. Waiting out `retry-after` before a resend belongs to `429`. Repairing the cause belongs to `400`, `401`, `403` and `413`. Investigating whether the files were stored belongs to a missing response or a `5xx` other than `registration_pending`, and also to a `404` that neither the IDs you sent nor any other `404` cause explains. Looking first for a plugin that your own previous try created is the step for `409 plugin_name_taken`.